A developer who wants Claude API calls made through the Anthropic TypeScript SDK to appear as OpenTelemetry spans does not have to pass tracing options to the client. A tracer provider, the OpenTelemetry object that creates spans, only needs to be in place globally ahead of the earliest call to be traced. After that, `new Anthropic()` with no arguments yields spans for requests like `client.messages.create`. The registration function is `setGlobalTracerProvider`, on the `trace` object of `@opentelemetry/api`.

```typescript
import Anthropic from "@anthropic-ai/sdk";
import { trace } from "@opentelemetry/api";

trace.setGlobalTracerProvider(provider); // your tracer provider, registered first
const client = new Anthropic();
```